A C# developer looking for Anthropic's conversion functions between Model Context Protocol (MCP) types and Claude API types finds them in a package of their own. These client-side MCP helpers live in `Anthropic.Mcp`. The client that connects to the MCP server comes from elsewhere, namely the official `ModelContextProtocol` package on NuGet, so the setup takes two commands:

```bash
dotnet add package Anthropic.Mcp
dotnet add package ModelContextProtocol
```